### Which agreement covers Claude Platform OAuth during the beta?

*We already operate under Anthropic's Commercial Terms. I figured nothing else applies when we add sign-in or Linked billing. Correct?*

Not quite. Claude Platform OAuth is a Beta Service (prerelease software), and it is provided under two things together:

1. Your agreement with Anthropic, such as the Commercial Terms of Service: https://www.anthropic.com/legal/commercial-terms
2. The Service Specific Terms: https://www.anthropic.com/legal/service-specific-terms

The Commercial Terms are named as an example of that agreement, and the Service Specific Terms apply alongside it. Use of the Claude name and logo has its own documents: the Linked Identity Terms for the sign-in button and the Linked Billing Beta Terms for the Linked billing button. During the beta, endpoints, parameters and behavior can change, and the service might not be suitable for production use.